**Q: Where do I change microphone or camera preferences in the Zoom Windows Meeting SDK? I only see in-meeting controllers.**

Those preferences live under a separate service, `ISettingService`. The singleton hierarchy guide in the partner-built Zoom plugin, part of Anthropic's knowledge-work-plugins repository, lists four paths from it:

| Feature | Navigation path |
|---|---|
| Audio settings | `ISettingService` → `GetAudioSettings()` |
| Video settings | `ISettingService` → `GetVideoSettings()` |
| Recording settings | `ISettingService` → `GetRecordingSettings()` |
| Share settings | `ISettingService` → `GetShareSettings()` |

The guide groups these under settings and pre-meeting features. In-meeting actions start from a different root: muting audio, for example, goes through `IMeetingService` → `GetMeetingAudioController()`. For audio, video, recording or share settings, begin at `ISettingService` and call the matching getter.